**Different emails to a small business get different reply patterns**

A customer asking a routine question should get the answer and a close, without preamble, as in this sample:

```
Hi Marisol,
Yes — the filter size for that unit is 20x25x1. Any hardware store carries it.
Swap it every three months and you'll be fine.
Thanks, Ray
```

When an owner's promise comes due, the reply should name that promise rather than pretend the conversation is new. Those are two of six cases; the other four are scheduling, an unhappy customer, something that can't be answered, and declining. All six patterns are written for Claude in the inbox-manager skill's reply-drafting reference in Anthropic's Small Business plugin.